**Code review: analytics calls in a Rust reporting job**

A pull request adds a report built on the beta organization analytics resources of the Anthropic Rust SDK. Its row builder expects `BetaAnalyticsProjectActivity` items for projects.

```rust
// project_params: ProjectListParams
client.beta().organization().analytics().projects().list(project_params).await

// skill_params: SkillListParams
client.beta().organization().skills().list(skill_params).await

// connector_params: ConnectorListParams
client.beta().organization().analytics().connectors().list(connector_params).await
```

**First call: change requested.** This method sends `GET /v1/organizations/analytics/projects` and returns `Page<BetaAnalyticsSessionProjectActivity>`, which is not what the row builder expects. `Page<BetaAnalyticsProjectActivity>` comes from the other project method, at `GET /v1/organizations/analytics/apps/chat/projects`. Both take `ProjectListParams`, which makes the mix-up easy.

```rust
client.beta().organization().analytics().apps().chat().projects().list(project_params).await
```

**Second call: change requested.** The chain skips `analytics()`. Skill activity comes from `client.beta().organization().analytics().skills().list(SkillListParams)`, which sends `GET /v1/organizations/analytics/skills` and returns `Page<BetaAnalyticsSkillActivity>`.

**Third call: approved.** It sends `GET /v1/organizations/analytics/connectors` and returns `Page<BetaAnalyticsConnectorActivity>`.

**Missing calls.** The description promises plugin and artifact figures, and the connector and skill methods are not the ones for those. Plugins have their own method, `client.beta().organization().analytics().plugins().list(PluginListParams)`, which requests `GET /v1/organizations/analytics/plugins` and returns `Page<BetaAnalyticsPluginActivity>`. Artifacts use `client.beta().organization().analytics().artifacts().list(ArtifactListParams)`, which requests `GET /v1/organizations/analytics/artifacts` and returns `Page<BetaAnalyticsArtifactActivity>`. Please add both, each with its own parameter type.